**Importing `anthropic_beta_claude_tag_slack_workspace`**

An `anthropic_beta_claude_tag_slack_workspace` address is the target when you import a Claude Tag Slack workspace into Terraform. The procedure matches a channel import. Add an `import` block with that address in `to` and the workspace's `slws_` ID in `id`, have `terraform plan` generate the resource block with `-generate-config-out`, review it, and run `terraform apply`. List Slack Workspaces returns the `slws_` ID. The Claude Tag API is in beta for Claude Enterprise organizations only.